**I drive `/claude-api hillclimb` three ways: in chat, from a long-lived SDK session and with `-p`. Is the eval launched the same way in each?**

Two of the three match. An interactive session and an SDK session that stays open both start the eval runner as a single `Bash` call with `run_in_background: true` and a `timeout` that covers the run. The one-shot headless `-p` run is the exception, and there the eval must stay in the foreground. Background work is stopped when a `-p` run ends, so a backgrounded eval would be stopped along with it. Being headless doesn't decide the matter, since the open SDK session is headless too. What counts is whether the session outlives the background command.